**I like Claude Code. Can my own app use those models, and what do I decide first?**

Yes. Claude Platform opens the models that claude.ai and Claude Code run on to your own programs; they are the same Claude models, reached through code.

Your first architectural decision is who operates the agent loop, meaning the cycle in which Claude asks for a tool, gets the result and continues. With the Messages API, that loop is yours to write and run. With Claude Managed Agents, the loop, the tools and the sandbox are run for you. A rough guide: the Messages API is best for single-turn responses and low-level control, and Claude Managed Agents is best for complex, long-running agents.